The `description` field of `tool_search`, the tool-discovery meta-tool in the Claude Cookbook recipe "Tool search with embeddings" (Python, November 24, 2025), tells Claude what the tool returns and when to call it. It states the purpose, says that definitions for matching tools come back, and names the trigger: needing a tool that is not yet available.

```python
"description": "Search for available tools that can help with a task. Returns tool definitions for matching tools. Use this when you need a tool but don't have it available yet.",
```